**What should I send support about a fallback credit problem?**

*I've been going in circles with Claude's fallback credit beta, the thing that's supposed to keep me from paying to cache a conversation twice when I retry a refusal on another model. I'm ready to ask for help. Is the ID of the failing retry all they need?*

Send two request IDs: the one for the refusal and the one for the retry. The retry's ID alone leaves out the request that the token came from. If your logging captures IDs only for calls that return errors, extend it to record the refused request's ID as well, so that you have both on hand when you contact support.